SEP-2596, the Model Context Protocol (MCP) feature lifecycle policy created on 2026-04-17, makes removal of a Deprecated feature a deliberate decision by the Core Maintainers. They take it during release preparation, after the minimum deprecation window has elapsed, and they must first confirm that the migration target named in the deprecation SEP, if there is one, is still Active. The design mirrors tier advancement in SEP-1730, the SDK Tiering System, where advancement is likewise a maintainer decision rather than a timer expiring.